**Server-side fallback model support, by family**

Server-side fallback, the beta Claude Platform feature that retries a refused request on another model, supports models from four families:

- **Fable:** `claude-fable-5-2`, `claude-fable-5-1`, `claude-fable-5`
- **Mythos:** `claude-mythos-5-2`, `claude-mythos-5-1`
- **Opus:** `claude-opus-5-6`, `claude-opus-5-5`, `claude-opus-5`
- **Sonnet:** `claude-sonnet-5-6`, `claude-sonnet-5-5`

The feature's beta header is `server-side-fallback-2026-07-01`, and it is in beta on the Claude API and on Claude Models on Google Cloud (Anthropic managed).